**Third-party marketplace (Claude Code plugins)**

Third-party is the tier for every Claude Code plugin marketplace that carries neither one of Anthropic's official names, such as `claude-plugins-official`, nor one of its community names, such as `claude-community`. A marketplace here means a catalog that lists plugins and where to fetch them. The tier covers catalogs from familiar publishers too: a marketplace published by your coworker or by your own organization is third-party.